**C# and Go both write `client.Beta.Organization.Users`, so I figured listing members is the same call in each. True?**

Just the path is shared. Both Anthropic SDKs capitalize the accessor for the Admin API (the organization-management API) as `client.Beta.Organization.Users`, and from there they diverge.

In C#, you call `client.Beta.Organization.Users.List(new() { Limit = 10 })`. With the resulting page in a variable named `page`, `await foreach (var u in page.Paginate())` moves through all pages automatically.

In Go, auto-paging is chosen in the method name: `client.Beta.Organization.Users.ListAutoPaging(ctx, params)`. You advance with `.Next()` and read each member with `.Current()`, then check `.Err()` once the loop finishes.

So C# gets auto-paging from `Paginate()` on the page, and Go gets it from the object that `ListAutoPaging` returns.